**`has_more` and `next_page` on List RBAC Role Permissions**

`has_more` and `next_page` are the pagination fields of the Claude API's List RBAC Role Permissions endpoint, which is available to Claude Enterprise organizations only. `"has_more": true` means the RBAC (role-based access control) Role has further permissions beyond the current page. `next_page` then holds an opaque cursor string, and the client sends it back as the `page` query parameter on its next request.

```json
"has_more": true,
"next_page": "eyJjdXJzb3IiOiAicmJhY19yb2xlXzAxIn0"
```